**Measuring what a Claude Code plugin contributes**

To show how much a plugin adds, `claude plugin eval` normally runs each case an equal number of times with the plugin loaded and without it. It scores the two groups separately, subtracts the no-plugin score from the plugin score, and presents all three figures in the summary and report. The group with the plugin is called the with-arm, the group without it is the without-arm, and the difference between them is labeled `Δ`.